Marisol runs operations for a mid-sized catering company and loses most of Monday to formatting: she pastes figures into a spreadsheet, fixes the layout of a weekly memo, and rebuilds the same slides for the owners. The thinking she is paid for gets squeezed into the last hour.

File creation in Claude addresses this. Claude creates and edits spreadsheets, documents, presentations and PDFs directly, then returns the files so that she can keep editing them. She can give Claude her existing files and ask for the updated spreadsheet, the memo and the deck as actual files, which removes the manual work of formatting and building them herself.

If her company is on a Team or Enterprise plan, the guidance titled "Configuring network access" has additional information about code execution and file creation security.